# Architecture Review Notes: A Second Model Behind a Claude Fable 5.1 Research Agent

**Proposal.** The research agent runs multi-step jobs on Claude Fable 5.1. When a classifier refuses a request mid-job, the run currently stops. The team proposes adopting refusals and fallback, which is how Claude Platform handles classifier refusals and retries the request on another Claude model.

**Reviewer question 1: will a long conversation fit the second model?** By stated limits, yes. Claude Fable 5.2, Claude Opus 5.6, Claude Sonnet 5.6 and Claude Haiku 5.5 each have a 1M-token context window and 128K max output, the same figures as Claude Fable 5.1. Size does not rule any of them out.

**Reviewer question 2: what does the retry cost?** Every candidate has lower base prices than the $10 / $50 per million input / output tokens of Claude Fable 5.1:

- Claude Fable 5.2: $8 / $40
- Claude Opus 5.6: $4 / $20
- Claude Sonnet 5.6: $2 / $10
- Claude Haiku 5.5: from $0.10 / $0.50

**Reviewer question 3: what happens to reasoning already in the conversation?** A retry on another model is a model switch. Preserved thinking determines when thinking blocks from Claude Fable 5.1 stay usable across model switches, and also across changes to the conversation. The team must check those rules for the chosen pair of models and should not assume that the blocks carry over. The same check applies if the agent edits earlier turns.

**Reviewer question 4: do the prompts transfer?** The agent's prompts follow Anthropic's prompting guidance for Claude Fable 5.1, which targets long-horizon and agentic work. That guidance is model-specific, so the prompts need testing on the second model.

**Outcome.** Approved, provided questions 3 and 4 are answered in writing before launch.